Claude creates spreadsheet files for more than invoices. It can also organize other records, such as expenses or project tracking, and in each case it applies features that make sense for the user's specific situation. The aim is a spreadsheet that fits how the person works, so it helps to tell Claude about the business and the metrics that matter.